Aisha, a property manager on the Claude Max plan, just uploaded her instructions for writing tenant notices. The upload went through without errors, and she plans to rely on it for tomorrow's batch of letters. Her upload is a custom skill, and a successful upload isn't the last step. The recommended practice is to test a newly uploaded skill with a few different prompts and confirm that it works as expected. Aisha might ask Claude for a rent reminder, then a maintenance notice, then phrase the same request casually, checking each result against her format. If Claude doesn't use the skill, she can verify it is toggled on in Customize > Skills, check that its description explains when it should be used, or name the skill explicitly in her request.